**How a model knows which skills exist**

For roughly 50-100 tokens per skill, an agent can tell its model about every available skill as soon as a session begins. Only two pieces of information are loaded for each one at that point: its name and its description. In Agent Skills this list is called the catalog, and it forms tier 1 of the loading strategy known as progressive disclosure, ahead of the instructions and resources tiers.